**What actually happens when I run Claude Code "in the cloud"? Do I have to install anything first?**

No local setup is needed. A Claude Code cloud session runs Claude Code on cloud infrastructure instead of your own computer, and that infrastructure is managed by Anthropic by default. You pick a GitHub repository and submit a task, for example from claude.ai/code in a browser. Claude then clones that repository into an isolated virtual machine, makes its changes there, and pushes a branch to GitHub. Your part is to review the branch when it arrives. Cloud sessions are offered on Pro, Max, Ultra, and Team plans, and to Enterprise users whose seat includes Claude Code.